Queuing a command so that it can be retried later is the fallback when the Zoom REST API answers with `429` or a `5xx` status. The primary response, tried first, is a retry with backoff, meaning a wait between attempts. This guidance comes from the Zoom plugin in the anthropics/knowledge-work-plugins repository, whose reference "Distributed Meeting Creation and Event Processing with Fallbacks" lists it in the fallback matrix as "REST `429` / `5xx`".